**Dropbox connector for Claude: questions and answers**

*I'm new to Claude and keep most of my work in Dropbox. Is there some way to get Claude working with those files, or do I have to keep jumping between the two apps?*

There is a Dropbox connector for Claude, listed in the Claude marketplace. It connects your Dropbox files directly to Claude. The listing names four things you can do through it without switching tools: search your files, organize them, save content that Claude generates, and create sharing links. Its tagline sums this up as "Search, organize, and take action on your Dropbox content." The marketplace page has an "Add to Claude" button.

*If I connect Dropbox, Claude can see every file in Dropbox, including ones I can't open myself. Right?*

No, that belief is mistaken. The Dropbox connector for Claude respects the Dropbox permissions you already have. Its marketplace listing puts it this way: "It respects your existing Dropbox permissions, and Claude only works with files you already have access to." Your own access in Dropbox sets the boundary. A file that you can reach is one Claude can work with through the connector, and a file that you have no access to stays outside what Claude works with.

*Full tool list for the Dropbox connector?*

The Dropbox connector for Claude provides 19 tools. In the order that its Claude marketplace listing gives them, they are `check_job_status`, `copy`, `create_file`, `create_file_request`, `create_folder`, `create_shared_link`, `delete`, `download_link`, `fetch`, `file_preview`, `get_file_metadata`, `get_file_request`, `get_shared_link_metadata`, `list_file_requests`, `list_folder`, `list_shared_links`, `move`, `search`, and `who_am_i`. Four of those names start with `create_`, three with `get_`, and three with `list_`. The remaining nine are `check_job_status`, `copy`, `delete`, `download_link`, `fetch`, `file_preview`, `move`, `search`, and `who_am_i`.

*I've set up a few connectors before. My recollection is that the Dropbox one covers shared links and file requests evenly, with a create, a get and a list tool for each. Do I have that right?*

Yes, that is correct. The Dropbox connector for Claude has three tools with shared links in their names: `create_shared_link`, `get_shared_link_metadata`, and `list_shared_links`. Another three are named for file requests: `create_file_request`, `get_file_request`, and `list_file_requests`. One naming difference is easy to miss, since the get tool for shared links ends in `_metadata` while `get_file_request` has no such suffix. Together these six make up part of the connector's 19 tools.